**Q: My understanding is that Anthropic's 3-statement-model skill colors a declining margin red. Do I have that right?**

No, the color is subtle yellow. In the formatting reference of the 3-statement-model skill, from the GitHub repository anthropics/financial-services, a negative margin trend is flagged for review in subtle yellow.

The other margin row rules are as follows. Margin % rows are indented, set in italics and shown to 1 decimal place. A positive trend needs no special formatting, though subtle green is allowed. For a margin that is below the peer average, the reference says to consider highlighting it for discussion, which makes that highlight optional rather than required.